A developer at a property management firm wants tenants' records, repair requests and payment charts all available inside a chat with Claude. Her first sketch is a single panel with tabs that handles everything.

The build-mcp-app skill, part of Anthropic's mcp-server-dev plugin in the claude-plugins-official repository, advises against that. An MCP app is an MCP server that also serves widgets, meaning interactive components rendered inline in chat. The skill's rule is one widget per tool: "One tool → one focused widget → one clear result shape." It tells builders to resist the mega-widget that does everything, and its stated reason is that Claude reasons about focused widgets far better.

Following that rule, she builds a picker tool for choosing a tenant and a separate display tool for the chart, each with its own small widget.